**When per-user skill spend adds up to less than the skill's total**

Rows broken out with `group_by[]` or narrowed with `filter[]` may add up to less money than the ungrouped row for the same skill and period. The gap is spend attributed to a member and skill on a day when that pair had no counted usage, which such cuts leave out. This affects `attributed_list_price` and `estimated_overage_spend` in Get Skill Usage (`GET /v1/organizations/analytics/skills`, Claude API, Claude Enterprise, `read:analytics`). Adding across days is safe, and `starting_date`/`ending_date` returns that sum for either field. Grouping by `user_id` shows each user's own attributed overage.